**Repeating a skill on a timer with Claude Code's /loop**

*We have a `/review-pr` skill that I run by hand several times a day on the same pull request. Can I put the skill itself on repeat without rewriting it as a prompt?*

You can. `/loop`, which re-runs a prompt while your Claude Code session stays open, accepts a skill in the place of the prompt:

```text
/loop 20m /review-pr 1234
```

This re-runs the skill with the argument `1234` on each iteration, at a 20-minute interval.

One restriction applies. A scheduled fire only runs skills that Claude is allowed to invoke on its own. If your skill is marked `disable-model-invocation: true`, for example, it reaches Claude as plain text and does not execute.